**Q: Someone sent me a repository that I don't entirely trust, and I'd still like to run the Claude Security plugin over it. What's the recommended way to do that?**

Sandbox the whole Claude Code session first. That is the advice in the Claude Security plugin's security policy for code you do not fully trust, since the plugin adds no isolation of its own. The policy suggests sandbox-runtime, found at https://github.com/anthropic-experimental/sandbox-runtime, a tool that enforces filesystem and network restrictions at the OS level without a container. For setup, go to sandbox-runtime's own README, which covers how to run Claude Code inside it.